**Setup refuses to finish after two abandoned installs**

Two half-finished installs are behind a veterinary clinic chain's platform engineer, who wants Claude Enterprise members to reach an appointment-booking MCP server through an MCP tunnel. The third attempt fails, and claude.ai shows "Limit of 2 certificates reached."

A tunnel holds at most two certificate authorities (CAs), the certificates that sign the proxy's server certificate. Every CA that isn't revoked counts, even an expired one, so waiting frees nothing. MCP tunnels in Claude Enterprise have two setup repairs that fit: revoke an unused CA, and run setup again.

The tunnel stack's setup component adds, views, and revokes CAs with a setup token. An Owner or Primary Owner creates that token in claude.ai for 1 or 7 days and revokes it after setup. Code that calls the beta tunnel certificate API with a setup token must send this header:

```
anthropic-beta: mcp-tunnels-2026-06-22
```